**Revoke**, on a certificate's row in the Claude Console, is the last step of replacing an MCP tunnel's CA certificate without downtime. A tunnel holds up to two active certificates, so first register the new one beside the old, redeploy your proxy with the new key pair, and confirm that traffic is flowing. Then click **Revoke** on the old certificate. Archiving plays no part in this, and it would permanently stop the tunnel from accepting connections. MCP tunnels route traffic to private MCP servers and are a Claude Platform research preview that requires requesting access.